Knowing who competes in a market takes more detail than an overview gives: what the key players launched recently, how they are funded, what revenue they report where that figure is available, how they position themselves and what market share they are estimated to hold. After sizing the market, a user can continue the conversation and have Claude Cowork research these points and generate competitor profiles, for instance for the top 5 players.